**Q: Does the `incident-triage-runbook` skill make the agent write a findings file after every investigation? I thought it always did.**

Not always. The skill, part of the "Ship Your First Managed Agent" workshop in Anthropic's anthropics/cwc-workshops repository, makes the file conditional on the agent having been handed an incident id. In that case the agent also saves a structured version of its findings as JSON at this path:

```
/workspace/findings/<INCIDENT_ID>.json
```

`<INCIDENT_ID>` is replaced by the id that the agent was given. The file is written in addition to the normal reply, which still carries short evidence and a one-line root cause. Its stated purpose is to let the postmortem be built from it.